**Asking the Claude LangChain RAG agent a question**

Getting an answer from the XML agent in the Claude Cookbook tutorial of March 14, 2024 (Python, langchain 0.1.11) means sending a dictionary of two keys and reading one key back. The question goes in `input`, `chat_history` is passed as `""`, and the reply is found in `out["output"]`. The call that does this is the `invoke` method of the tutorial's `AgentExecutor` object, `agent_executor`:

```python
user_msg = "can you tell me about llama 2?"
out = agent_executor.invoke({"input": user_msg, "chat_history": ""})
print(out["output"])
```